**Briefing for an HR lead: Base44**

**Subject.** Base44 is an app-building platform, powered by Claude, for making custom internal tools. This briefing summarizes what its Claude Marketplace listing says that bears on an HR department.

**Who uses it.** HR is one of the groups the listing names, together with sales, finance, operations and other teams in big organizations. According to the listing, these teams create and ship custom internal tools on their own, with the frontend, backend, database and integrations included.

**What it offers HR.** Under the heading of HR and people operations, Base44 can replace email chains with structured workflows. Three processes are named as candidates:

1. onboarding
2. performance reviews
3. time-off approvals

The listing describes the outcome this way: "HR runs the full process in one place, from request to completion." A time-off approval, for example, would be handled as a structured workflow from the request through to its completion, where it had previously been carried by a chain of emails.

**How it is bought.** The Claude Marketplace is where Base44 is available. If the organization already has an Anthropic commitment, that commitment can be applied to Base44. The listing adds that everything runs on the customer's existing Anthropic credits. For an HR lead, the relevant purchasing question is therefore whether the organization holds such a commitment.